The fastest way to convert Zoom's raw YUV video frames to RGB on Linux is an OpenGL shader, and it is also the one complex option. An SDL2 YUV texture comes next, very fast and simple. Below it is libyuv with SIMD, which is fast and simple, while manual conversion on the CPU is simple but slowest. These ratings come from the CPU versus GPU comparison in the Zoom plugin's guide to the Linux Video SDK.